The prune and context editing tied on one metric and diverged on another in Anthropic's long triage runs on Claude Sonnet 5 (August 19, 2026). With either lever, 85% of prompt tokens over the whole run were read from the prompt cache. Relative to the job with no lever, however, the prune cost 39% less while context editing cost 4% more, a difference Anthropic treats as no change. For the prune, the cached share was 89% on the first request following a task boundary and 81% on the remaining requests.